**Hi all, I'm pretty new to using Claude on Amazon Bedrock. I don't really want to file a formal support case yet. Is there somewhere I can just ask the community?**

Yes, go to AWS re:Post. That's where people who use Claude in Amazon Bedrock are directed for community-based support, so it suits the kind of informal question you're describing. If your question turns out to need official customer support, the contacts change: get in touch with AWS Support or reach out to your AWS account manager. So for Claude in Amazon Bedrock, AWS re:Post covers the community route, while AWS Support and your AWS account manager cover customer support inquiries.